**How to keep an audit log of outcome evaluations in Claude Managed Agents (Python)**

A per-iteration log of verdicts and token counts can be built from events that a Managed Agents (beta) session already emits. An outcome, started with `user.define_outcome`, has a separate grader score the agent's work against a rubric. Its three event types (`span.outcome_evaluation_start`, `span.outcome_evaluation_ongoing` and `span.outcome_evaluation_end`) show up in `sessions.events.stream` and `sessions.events.list`, mixed in with the `agent.*` and `session.*` events.

1. Filter by `type`, and keep the start and end events.
2. From each start event, which announces that scoring has begun, record `outcome_id` and `iteration`. Add one to `iteration` for display, because it is 0-indexed.
3. From each end event, store the event's `id`, its `processed_at` timestamp, the `result` and the `explanation`. The explanation is text, for example "All 12 criteria met: ...".
4. Store all four counters in `usage`.

The function below takes an end event as parsed JSON:

```python
def log_row(event: dict) -> dict:
    usage = event["usage"]
    return {
        "event_id": event["id"],
        "at": event["processed_at"],
        "start_id": event["outcome_evaluation_start_id"] or None,
        "result": event["result"],
        "explanation": event["explanation"],
        "input_tokens": usage["input_tokens"],
        "output_tokens": usage["output_tokens"],
        "cache_creation_input_tokens": usage["cache_creation_input_tokens"],
        "cache_read_input_tokens": usage["cache_read_input_tokens"],
    }
```

The `or None` handles a specific case. When a `user.interrupt` arrives before evaluation has started, the end event still appears, but `outcome_evaluation_start_id` is an empty string. A database column that references the start event should allow a null for that row, and any join on the field should skip it.